Lena, an iOS developer on a Mac, wants each of her parallel Claude Code workers in its own pane. She has never used a terminal multiplexer and wonders how to begin, while a coworker on another operating system asks whether the same setup will behave equally well for him.

What she wants is split-pane mode in Claude Code agent teams, an experimental feature that stays off until `CLAUDE_CODE_EXPERIMENTAL_AGENT_TEAMS=1` is set. Split panes need tmux or iTerm2. The suggested entrypoint into `tmux` is to run it in iTerm2 like this:

```bash
tmux -CC
```

Her coworker should know that `tmux` has known limitations on certain operating systems and traditionally works best on macOS. If panes give him trouble, the in-process mode runs all teammates in the main terminal and works in any terminal.